An in-place upgrade to the Claude Team plan refunds any prepaid usage credits held on the individual account. In-place means that the user's existing organization is upgraded and keeps its organization ID, rather than a separate Team organization being created. The credit refund is one of the things that happen as part of that kind of upgrade.